A coffee roastery's wholesale ordering bot calls Claude on the Claude API today, and the company may switch cloud vendors next year. The Python developer wants to delete a homemade call-execute-reply loop without becoming tied to one host.

The SDK tool runner runs tools when Claude calls them and manages the request/response cycle. With the Messages API it is in beta for all models on the Claude API, Claude Platform on AWS, Amazon Bedrock, Amazon Bedrock (bedrock-runtime), Claude Models on Google Cloud (Anthropic managed and Google managed) and Microsoft Foundry.

On the Claude API, with `check_roast_stock` defined through the `@beta_tool` decorator:

```python
client = anthropic.Anthropic()
# ...
runner = client.beta.messages.tool_runner(
    model="claude-opus-5-6",
    max_tokens=1024,
    tools=[check_roast_stock],
    messages=[{"role": "user", "content": "Is the house blend in stock?"}],
)
print(runner.until_done())
```

Human-in-the-loop approval, custom logging or conditional execution calls for the manual loop instead.